Sending the schema is half of a structured outputs exchange in Python, and reading the result is the other half. With the Anthropic Python SDK, a request made through `client.messages.parse` with `output_format` asks Claude for JSON that follows the given Pydantic class, and the call hands back a response object.

```python
from pydantic import BaseModel

client = Anthropic()


class APIError(BaseModel):
    code: str
    detail: str


response = client.messages.parse(
    model="claude-opus-5-6",
    max_tokens=1024,
    output_format=APIError,
    messages=[{"role": "user", "content": "Describe an error for an invalid email."}],
)

print(response.parsed_output)
```

The structured result is found on that object under the name `parsed_output`.